`trials_search` is a tool of the Clinical Trials MCP connector, as listed in the Healthcare MCP Tool Reference of Anthropic's Prior Authorization Review Skill (anthropics/healthcare repository). It searches ClinicalTrials.gov by condition, intervention, sponsor, location, status or phase, and it supports geographic radius search. A search returns up to 100 results, sorted by most recently updated.